Lena runs build infrastructure with Claude Code's self-hosted runner, and some sessions work in clones without workspace trust. After an upgrade, diffs there sometimes fail or report edits that nobody made.

Claude Code 2.1.348 explains this as a breaking change. On the self-hosted runner, git reads without workspace trust now skip most of a clone's filters, though not plain Git LFS. As a result, diffs can fail or show false edits, and partial clones may need a full fetch.

The same reads became stricter in other ways. They fail on a symlinked `.git/index` or `.git/objects` entry. They also ask first for `git ls-remote`, after a prefix like `timeout`, and on Windows.

Lena checks her clones for filters, for symlinked entries at those two paths, and for partial clones needing a full fetch.